**Canonical `product` names in Claude API organization analytics**

The `product` dimension in the Claude API's organization analytics endpoints uses the canonical Cost & Usage product names: `chat`, `claude_code`, `cowork`, `office_agent` and `chat_cowork_unified` (Chat and Cowork unified). Not every endpoint shows all five. On `/plugins`, only `cowork`, `claude_code` and `chat_cowork_unified` occur, as they are the only surfaces with plugin attribution. `/apps/chat/projects` does not support the dimension and rejects a `product` entry in `group_by[]` or `filter[]`.